**Questions and answers: getting an agent's reply onto the console with the Anthropic Java SDK**

*Which call gives me a Claude Managed Agents session's live events?*
Use `client.beta().sessions().events().streamStreaming(session.id())`. It delivers the session's events over SSE (server-sent events), and you open it as the resource of a try-with-resources block.

*Can I send my prompt and then start listening?*
Do it the other way around. The stream carries only events that happen after it opens, so open it first and send the user message from inside the `try` block.

*Does a plain `for` loop work on the stream?*
Yes, with Java SDK 3.3.0 or later. Direct iteration with `for (var event : stream)` needs that version.

*Where is the agent's text?*
It is in agent message events. Test `event.isAgentMessage()`, walk the blocks in `content()`, and print those for which `text()` is present.

```java
import com.anthropic.models.beta.sessions.events.BetaManagedAgentsUserMessageEventParams;
import com.anthropic.models.beta.sessions.events.EventSendParams;

try (var stream = client.beta().sessions().events().streamStreaming(session.id())) {
    client.beta().sessions().events().send(session.id(), EventSendParams.builder()
        .addEvent(BetaManagedAgentsUserMessageEventParams.builder()
            .addTextContent("Explain what the build script does")
            .build())
        .build());

    for (var event : stream) {
        if (event.isAgentMessage()) {
            event.asAgentMessage().content().forEach(block ->
                block.text().ifPresent(textBlock -> System.out.print(textBlock.text())));
        }
    }
}
```

*Is that snippet a complete loop?*
No. It shows ordering and printing only. A working loop also needs exit conditions for session status events and branches that answer tool calls paused for your decision.